After choosing which agents to review on a self-hosted Claude Managed Agents server, an operator may want results now instead of after the scheduled run. Sessions are normally reviewed for risky behavior by a check that happens every day. To trigger a risk detection check on the spot, go to the console on your server and use **Run check**.